The Yardi Matrix plugin for Claude, which offers real estate market intelligence, includes five data and query tools. They are the first five entries in the list of tools on its Claude marketplace page, and they appear there by name in this order:

```
get_dataset_summary
validate_data_quality
get_schema_info
get_query_guidance
search_data_types
```